Five kinds of change to a Security posture attestation have a documented name in the Activity Feed of Anthropic's Compliance API. Recording one for a control that had none is `attested`. Saving it again gives `changed` if the value differs and `renewed` if the value is the same. An attestation that a person clears is `cleared`, and one that ends automatically, without a person, is `lapsed`. The name appears in the `action` field of the `org_security_control_attestation_updated` activity.